**Adding `fallbacks` on turn six of a threaded agent loop**

An agent on the Claude API runs five turns of a message thread (Messages API beta, header `message-threads-2026-08-12`) without server-side `fallbacks`, then adds the field on the sixth. The API rejects that request with a 400, because `fallbacks` belongs on every request of a thread or on none; only its value may change. The developer can leave the field off as before, or begin a fresh thread that sends it from the first request. Keeping fixed fields the same or starting over is the general answer to this error, `thread_fingerprint_mismatch`.